Customer-facing applications and mission-critical processes should stay out of an organization's initial AI pilots, however valuable they might be. Priority goes instead to projects that would cause minimal disruption to the business if they failed. Anthropic states this as the second of two critical guidelines for pilot selection in its Enterprise AI Transformation Guide.